**Talking in person with someone who speaks another language**

Two people who are together in person but speak different languages can get help from Claude on a phone. This need is not the same as holding a spoken conversation with Claude itself in a chosen language, which is what voice mode offers. For communicating with the other person, a Claude user turns to live translation on their phone.